An IT administrator, Noor, supports a team split across MacBooks, Linux workstations and Windows laptops. One engineer has shared a Bash script that shows the model and context usage at the bottom of Claude Code, and Noor needs to know who can use that approach.

The script drives the Claude Code status line, the customizable bar that runs a configured shell script, feeds it JSON session data on stdin and displays what it prints. Bash scripts for the status line work on macOS and Linux, so those colleagues can save the file to `~/.claude/statusline.sh`, make it executable with `chmod +x ~/.claude/statusline.sh` and point the `command` of their `statusLine` setting at it.

Windows colleagues can have a status line too. On Windows it is configured with PowerShell or Git Bash, so Noor plans their setup around one of those two shells.